A Zoom webhook may be delivered more than once, so an endpoint could see the same `meeting.participant_joined` event twice. A handler should therefore be written so that a repeated delivery leaves the result unchanged, a property called idempotency. The partner-built Zoom plugin for Claude gives this recommendation in its guide "Meeting Details with Event Subscription", under the heading phrase "Handle events idempotently".